**Account linking in MCP Enterprise-Managed Authorization**

Account linking connects an enterprise identity to an existing account in the system behind an MCP (Model Context Protocol) Authorization Server. It relies on the claims in the ID-JAG (Identity Assertion JWT Authorization Grant) issued by the enterprise identity provider. A subject claim is always present, and an email claim may be present as well. The server uses the subject claim as the primary stable identifier for the user. The email claim is the fallback, used to match accounts that were created before enterprise-managed authorization was configured.